**`tool_addition` and `tool_removal` ride on a system message**

The block types `tool_addition` and `tool_removal` carry the two operations of mid-conversation tool changes, a Claude API beta. Each is a content block on a message whose role is `system`, and that message is appended to `messages[]`. In Python:

```python
{"role": "system", "content": [
    {"type": "tool_addition", "tool": {"type": "tool_reference", "name": "get_forecast"}},
]}
```

A removal uses the same envelope with `"type": "tool_removal"`. The request needs `inline-tools-2026-09-15` or `mid-conversation-tool-changes-2026-07-01` as a beta header and a supported model; Claude Sonnet 5 is not one.